**An error-free run doesn't prove that the repository was there**

A client can watch a session on a self-hosted Claude Managed Agents server run with no error while the agent never had the session's repositories. Silence from the API says nothing about whether they were cloned. Check which worker served the session's environment. If it was the local experimental worker started with `ant beta:worker poll`, that explains the gap, because cloning is something that worker doesn't do.